**Text-only history helpers need changes for Claude tool use**

Adding tools to a Claude application changes what a message can contain: an assistant reply may now have several blocks, with a tool use block describing a function call next to the text. Python code written earlier for plain chat, such as for Claude on Google Cloud's Vertex AI, likely assumes one text block per message. Any helper built on that assumption has to be revised to accommodate multi-block content. Typical candidates are the functions that append turns to the conversation list, such as `add_user_message` and `add_assistant_message`.